**We're moving a long-running agent off the Claude API. Is there a cloud option where we lose no model choice for compaction with preserved thinking?**

Two options match the Claude API model for model: Claude Models on Google Cloud (Google managed) and Microsoft Foundry (hosted on Anthropic). On both, the beta that lets thinking stay valid in turns kept after an API-written summary runs through the Messages API on Claude Fable 5.2, Claude Mythos 5.2, Claude Fable 5.1, Claude Mythos 5.1, Claude Opus 5.6, Claude Opus 5.5, Claude Sonnet 5.6, Claude Sonnet 5.5 and Claude Haiku 5.5.

Watch the hosting type if you pick Foundry. The full nine apply to the Anthropic-hosted offering, whereas Microsoft Foundry (hosted on Azure) lists four of them.